A machine learning engineer, André, runs Claude Code on a remote GPU server over SSH, without tmux. He selects some text, sees the notice `sent N chars via OSC 52` with his character count, switches to a chat window on his laptop, and pastes something stale.

Claude Code on a remote machine can't run a clipboard tool on the local machine. Outside tmux, when André selects text in fullscreen rendering or runs `/copy`, Claude Code sends the text to his terminal as an OSC 52 escape sequence instead. His terminal then decides whether to put it on the clipboard, and some terminals don't act on OSC 52.

Neither that notice nor the `/copy` message confirms that the text arrived. As a fallback, `/copy` also writes the copied text to a file and prints the path.